**Should I trim thinking blocks before changing models?**

No. A developer who moves a live conversation onto Claude Opus 5.6, or from it to another model, should go on passing every turn as before, thinking blocks included. The API sorts out compatibility: a thinking block that the current model can't read is dropped, and the account isn't charged for it. This handling covers model switches in the Messages API in both directions, so the client needs no filtering step of its own for unreadable blocks.